**Claude Managed Agents on Claude Models on Google Cloud (Anthropic managed)**

Claude Managed Agents, including sessions, is available through Claude Models on Google Cloud (Anthropic managed), the Claude API that Anthropic runs for Google Cloud projects. These features are available in beta:

* Agent configurations and async tools
* Cloud sandboxes and self-hosted sandboxes
* Event deltas, GitHub access and memory stores
* Multiagent orchestration, with dynamic workflows and session threads
* Outcomes and permission policies
* Scheduled deployments, session budgets and vaults

Some Messages API features also work with Claude Managed Agents, for example the Files API and the MCP connector.